A newsletter writer covering Jakarta-listed companies keeps getting the same reader question: which brokerage firms have been buying a stock, and which have been unloading it? Broker data from the Invezgo connector for Claude addresses this for the Indonesia Stock Exchange. The marketplace listing names five kinds: broker summary (the listing adds the Indonesian term bandarmologi), broker accumulation and distribution, broker inventory, broker stalker, and money-flow Sankey diagrams. To answer a reader, the writer can put the question to Claude in everyday language, as in the listing's own example, "Which brokers accumulated TLKM over the last month?" The listing says answers are backed by real market data. Access depends on an OAuth sign-in and an Invezgo account with an active ADVANCE, PRIME, MAX or ELITE plan.